**Does the automation recommender only cover JavaScript and Python formatters? I write Go and Rust.**

No, both of your languages are covered. The quick reference in the claude-automation-recommender skill, which ships in the claude-code-setup plugin for Claude Code, has a row for each. For a Go project it recommends a hook that runs gofmt on Edit, and for a Rust project it recommends one that runs rustfmt on Edit. Hooks are commands that run automatically in response to Claude Code events.

The skill's detailed entries detect Go by a `go.mod` file and Rust by a `Cargo.toml` file. They describe both as PostToolUse hooks, with standard Go formatting and standard Rust formatting as the value.